**Q: We haven't hooked up our ERP or CAD, so I assume the quoting chain in Claude for Manufacturing won't run for us?**

It will run. The `rfq-to-quote` skill requires no connectors. It works from a pasted RFQ (request for quote) and file exports, and it labels every missing piece. Where connections exist, it reads Microsoft 365 and either NetSuite or Infor M3. It uses Autodesk Fusion for the design step and CAM hours, which needs the desktop app open, with the connector. The RFQ and its drawings can come from Microsoft 365 mail and attachments, a folder or a paste, as PDF, XLSX, DOCX, image, email body or STEP.